For months, a chess-coaching app limited the model's private reasoning to a fixed number of tokens before it explained a position. Pointing the same request at Opus 4.7 on the Claude API produces a 400 error.

The request used the budgeted form of the `thinking` parameter, `thinking: {type: "enabled", budget_tokens: N}`. That form is removed on Claude Opus 5.6, Claude Sonnet 5.6, Claude Opus 5.5, Claude Opus 5, Fable 5/5.1/5.2, Opus 4.8 and Opus 4.7, and any of these models returns a 400 when it arrives. A 400 is not retryable, so the request itself has to change.

The replacement is adaptive thinking. The developer drops `budget_tokens` and sends this field instead:

```json
{
  "thinking": {"type": "adaptive"}
}
```